Tomasz is writing a GitHub workflow that has Claude sort new bug reports for a public game-modding tool. His first draft pastes each report's title and text straight into the instructions, and a teammate asks whether that is wise when strangers write those words.

The issue triage example in the Claude Code Action solutions guide avoids this. The context at the top of its prompt consists of two values, the repository and the issue number:

```yaml
prompt: |
  REPO: ${{ github.repository }}
  ISSUE NUMBER: ${{ github.event.issue.number }}

  Read this new issue with `./scripts/gh.sh issue view`, then:
```

Claude then reads the issue itself through the script. The guide gives the reason: anyone who can open an issue controls its title and body. Tomasz removes the title and text from his prompt, keeps `REPO` and `ISSUE NUMBER`, and lets Claude fetch the content with `./scripts/gh.sh issue view`.